Portability is the reason the plugin-dev mcp-integration skill gives for how a Claude Code plugin should refer to its own directory in Model Context Protocol (MCP) settings. Because every MCP configuration supports environment variable substitution, a path can begin with a variable that stands for the plugin directory:

```json
{
  "command": "${CLAUDE_PLUGIN_ROOT}/servers/my-server"
}
```

That variable, which the skill tells authors to use always, is `${CLAUDE_PLUGIN_ROOT}`.